A developer building a Linux note-taking assistant for Zoom calls is baffled. Sometimes her code reacts twice when something happens in the meeting, and sometimes it doesn't react at all, with no pattern she can see.

In the Zoom plugin's Meeting SDK Linux preflight runbook, found in Anthropic's `knowledge-work-plugins` GitHub repository, the fast decision tree addresses this: "Random event behavior -> listeners attached multiple times or detached too early." Listeners are the functions registered to receive events from the Zoom Meeting SDK.

She should check whether any listener gets attached more than once and whether any is removed before it is finished being needed. Other parts of the runbook indicate the intended timing: register event handlers when the SDK is initialized, and remove listeners and subscriptions during component or app teardown. It also says to keep handlers idempotent to avoid duplicate actions.